Tomás edits the AI policy for an engineering consultancy. A bare note that "there's a gap" is useless to him, because he needs the current wording and replacement text that reads like the rest of the document.

The sweep report of the policy-monitor skill, in the ai-governance-legal plugin from the GitHub repository anthropics/claude-for-legal, provides both. Each REQUIRED gap follows this template:

```markdown
**Source:** [filename / output type that triggered this]
**What's happening:** [plain description of the new practice]
**Current policy:** [quote the relevant section — or "No coverage"]
**Gap:** [what's missing or inconsistent]

**Suggested language:**
> *Add to / update [section name]:*
> "[Drafted policy text — specific, consistent with house style of the actual policy]"
```

ADVISABLE gaps, where the policy is silent but not in conflict, use a shorter form: the source filename, a description, the current policy quote or "Silent", and suggested language. The drafted text is for attorney review.